**I saw Linear and `#eng-bugs` mentioned in the email-agent demo's bug-forwarding action. So it updates a ticket and posts to Slack for me?**

It does neither. The TypeScript handler of `forward_bugs_to_engineering` (anthropics/claude-agent-sdk-demos) makes no call to Linear or Slack. Both names are only text in the last line of the email sent to engineering:

```
Please investigate and update the ticket in Linear. Tag in ${engineeringSlack} when you have an update.
```

The constant `engineeringSlack` holds `"#eng-bugs"`. Above that request, the email lists the priority, the affected feature, reproducibility, the reporter (`email.from_address`) and the report date (`email.received_at`). The AI analysis of the report follows, then the customer's original subject and full body. Updating the ticket and tagging the channel are left to the engineers.